**On my Windows laptop, Claude Code refused a tool call with this error, and I never set `onFailure`. I thought failed hooks don't block?**

```text
blocking because Git Bash wasn't found, so only exit code 0 or 2 counts as this hook's verdict.
```

Usually they don't, but Windows without Git Bash is an exception. There, a shell-form command hook (one whose `command` runs through a shell) on `PreToolUse`, `PermissionRequest`, or `PreSkillShellCommand` can block the action when it fails or times out with `onFailure` unset. That text means one of your hooks did so.

In this setup, every exit code besides 0 or 2 is a failure, even if the hook printed JSON that doesn't deny the call. Check the debug log to learn why the hook failed.